**Expires in, for an MCP tunnel setup token**

**Expires in** controls the lifetime of a setup token for a Claude Enterprise MCP tunnel. Left alone, the token lasts 1 day; selecting 7 days extends it. An Owner creates the token under **Setup tokens** on the tunnel's page in claude.ai and copies it right away, since it is shown once. Whoever holds it can add or revoke a certificate authority (CA) on the tunnel. Engineers who use their own certificates don't need one.